Before a developer starts using Zoom's MCP server from Claude, four conditions are worth confirming: an exported token, working tool discovery, the right OAuth scopes on that token, and enabled AI Companion features. A short diagnostic list that walks through these four items ships with the partner-built Zoom plugin in the knowledge-work-plugins repository that Anthropic hosts on GitHub. The file sits in the `partner-built/zoom-plugin/skills/zoom-mcp` folder and is titled "zoom-mcp RUNBOOK — 5-Minute Preflight".